**Q: I have a hook that checks Bash commands in my Python Agent SDK agent. If the check itself fails, I want the command stopped. Is there a setting for that?**

Set `on_failure="block"` on the `HookMatcher`, the dataclass in the Python Agent SDK (`claude-agent-sdk`) that matches hook callbacks to events or tools. With `"block"`, the action is blocked when a callback fails. The field accepts `"continue"` or `"block"` and defaults to `None`, so state `"block"` explicitly when you want that behavior.

```python
async def check_command(input, tool_use_id, context):
    ...

HookMatcher(
    matcher="Bash",
    hooks=[check_command],
    on_failure="block",
)
```